To stop a Claude API listing after a fixed total, the cap has to apply across pages, since the Anthropic CLI (`ant`) auto-paginates list endpoints. Shrinking the page size with `--limit` will not do it, as that flag only decides how large each server page is. The total is governed by `--max-items N`, so `--max-items 5` ends the listing at five results at most.